# Troubleshooting entry: first launch of the Claude Science desktop app on macOS and Windows

The Claude Science desktop app is the old standalone version of Claude Science, which is now part of Claude. Access to it ended on December 16, 2026 (January 8, 2027 for Enterprise), and it is no longer offered for download.

**Symptom (macOS): the application isn't supported, or its icon is crossed out.** The installed copy is for the other kind of Mac, so it can't run on this one. There is no download to replace it with.

**Symptom (macOS): nothing opened.** Click **Claude Science** in the Dock, or open it from the **Applications** folder. The Linux counterpart is a missing browser tab. There, copy the printed URL into a browser on the same machine, or run `claude-science url` for a fresh one.

**Symptom (macOS): some of Claude's tools can't start, and the error mentions the Xcode license.** This usually follows an Xcode update. Until the license is accepted, macOS won't run the Python that comes with Apple's developer tools. Agree to the license in Xcode with an administrator account, or run this command in Terminal, then ask Claude to try again:

```bash
sudo xcodebuild -license accept
```

**Symptom (Windows): the app was not installed because the file could not be confirmed.** The copy you opened still runs, but it isn't installed. If your IT team distributes the app, ask them why the PC couldn't confirm the file.

**Symptom (Windows): the app couldn't set up the app window engine.** First launch fetches that engine from `downloads.claude.ai`, and the usual cause is that the app couldn't reach the domain. Check the internet connection. On a corporate network, ask IT to allow `downloads.claude.ai`.